**Q: Our style guide lives in Google Drive, and there's a copy in Box too. Won't Brand Voice count it twice?**

The discover-brand skill in Tribe AI's Brand Voice plugin for Claude Cowork has rules meant to prevent that. It tells Claude to track source URLs so that the same document can be detected across platforms. When the same content appears in several places, Claude should prefer the most recently updated version. A third rule concerns Notion, whose AI Search federates, meaning it returns results from connected platforms. Claude notes when Notion federation brings back results from another platform, so that material is not searched twice.